Emeritus is the status that a Model Context Protocol (MCP) contributor moves to after stepping down from a role, as defined in SEP-2148, the MCP Contributor Ladder created on 2026-01-15. An emeritus contributor is recognized for past contributions and has no ongoing responsibilities or privileges. The status is reversible: the person may return to active status with abbreviated re-onboarding. SEP-2148 is Final and preserved as a historical record.